Oskar is wiring a physiotherapy clinic's website to Zoom's booking tool. Having seen the permission `scheduler:read:availability`, he expects the names for schedules to be just as short and starts typing them from memory.

Guessing would give him the wrong strings. For Zoom Scheduler's schedules endpoints, the granular OAuth scope (the permission string listed for an API endpoint) repeats the operation inside its resource name. The Zoom plugin's reference in Anthropic's `knowledge-work-plugins` repository lists:

| Endpoint | Scope |
|---|---|
| List schedules | `scheduler:read:list_schedule` |
| Get schedules | `scheduler:read:get_schedule` |
| Insert schedules | `scheduler:write:insert_schedule` |
| Patch schedules | `scheduler:update:patch_schedule` |
| Delete schedules | `scheduler:delete:delete_schedule` |

All five also come with an `:admin` suffix, such as `scheduler:write:insert_schedule:admin`. The word `schedule` stays singular in every scope, including `list_schedule`. Oskar should copy the strings exactly, down to the doubled verb in `scheduler:delete:delete_schedule`.